The Trend panel of the morning-plant-pulse dashboard in Anthropic's Claude for Manufacturing plugin follows the rule "A gap is drawn as a gap." Three conditions break the line: a day with no record, a record with `data_complete: false`, and a null metric. Such a point is never plotted as zero and never interpolated across. In the table under the chart, the cell reads "not computed" or "no run for this day", with the reason taken from the record's `gaps`.